A property management tool sorts tenants' maintenance requests into plumbing, electrical, and other categories using the Claude API. The developer copied the model choice from an unrelated project and never revisited it. The labels are correct, but staff wait longer than they'd like for each one.

Model selection is one of the most direct ways to reduce latency, meaning the time Claude takes to process a prompt and produce output. Anthropic offers a range of models with different capabilities and performance characteristics, so the choice should follow the application's own requirements for speed and output quality.

She should settle how fast the sorting must be and how good the labels must be, then choose the model that best fits both. If speed is critical, Claude Haiku 5.5 offers the fastest response times while maintaining high intelligence. In a Messages API request, its ID is `claude-haiku-5-5`.